Matching by `mcp_server_url` is how Claude Managed Agents (beta, header `managed-agents-2026-04-01`) picks a stored token for an MCP server. Each MCP credential in a vault, the collection of credentials for one end user, is keyed by this URL. When none of the vaults referenced by the session holds a credential for the server being contacted, the connection is still attempted, only without authentication. A server that requires authentication causes that attempt to error.